**Our homegrown OAuth endpoint returns just an opaque access token with no lifetime info. Will self-hosted Claude Managed Agents accept it?**

The server will use it, but it won't keep it. With the `oauth_exchange` supplier, the server trades an assertion from your callback for an access token at your token endpoint. If the endpoint's reply has no `expires_in` and the token has no `exp` claim, the server sends the token to your model gateway without storing it. It then asks for another token on every model call.

This happens only when both are missing. To avoid a token request per model call, have the endpoint include `expires_in` in its reply, or issue tokens that carry an `exp` claim.